claude.ai is where you check the paths of a Claude Tag Bundle credential that the Claude Tag API can read but can't update or delete. The API, a beta for Claude Enterprise organizations only, withholds path matching for every such read-only credential. A request for one comes back with `read_only` set to `true` and `path_prefixes` (Java, PHP: `pathPrefixes`; C#, Go: `PathPrefixes`) set to `null`. Depending on the SDK, that appears as `None` (Python, Rust), `nil` (Ruby, Go) or `Optional.empty()` (Java).